The head of a coding bootcamp installs Claude Desktop on classroom computers. She wants students unable to switch into the mode that bypasses permissions, and she wants file reads kept inside the folders they are working in. So far she has relied on a printed sheet of rules taped to each desk.

Managed configuration can carry both rules. Claude Desktop v1.46388.1 (2026-09-04) added two boolean keys: `disableBypassPermissionsMode`, which disables bypass permissions mode, and `blockReadsOutsideWorkingDirectories`, which blocks reads outside working directories.

With device management (MDM), she deploys them under those names by plist or registry. In JSON, for a local configuration file or bootstrap remote configuration, the names are the same and both sit under `workspace`:

```json
{
  "workspace": {
    "disableBypassPermissionsMode": true,
    "blockReadsOutsideWorkingDirectories": true
  }
}
```